**Co-occurrence and tils_diffusivity in Pathology Explorer**

`average_co_occurrence_{cell_type}_{cell_type2}_rad_20.0um` is a feature of Owkin's Pathology Explorer, the agent Claude reaches through the Owkin connector. It gives the average co-occurrence of the nuclei of two specified cell types within a radius of 20 micrometers, and it is provided for a selection of biologically relevant cell-cell interactions. Pathology Explorer also computes `tils_diffusivity`, a metric that quantifies the diffusivity of tumor-infiltrating lymphocytes for the slide.